**Decision Guide: Adding Agents to a Claude Code Plugin**

An agent in a Claude Code plugin is a subagent definition written in Markdown. The choices below draw on the plugin-structure skill from Anthropic's plugin-dev plugin.

**If one folder is enough,** place the files in `agents/`. Any `.md` file in that directory loads automatically, as with the skill's examples `code-reviewer.md`, `test-generator.md` and `refactorer.md`.

**If agents need a second location,** list both in the manifest, `.claude-plugin/plugin.json`, with an array of paths that are relative to the plugin root and start with `./`:

```json
"agents": ["./agents", "./specialized-agents"]
```

**When writing each file,** use the format that the skill shows. The YAML frontmatter carries a `description` of role and expertise and a `capabilities` list of specific tasks, and the detailed instructions come after it:

```markdown
---
description: Agent role and expertise
capabilities:
  - Specific task 1
  - Specific task 2
---

Detailed agent instructions and knowledge...
```

**When considering how the agent will be started,** allow for both paths. Users can call an agent manually, and Claude Code can also choose one automatically from the context of the task.

**When deciding what else goes in the manifest,** note that the skill recommends metadata beyond the required `name`. The recommended fields are `version`, `description`, `author`, `homepage`, `repository`, `license` and `keywords`, where `author` is an object holding `name`, `email` and `url`. Write `version` in semantic versioning form (MAJOR.MINOR.PATCH, such as `1.0.0`), and choose `keywords` for plugin discovery and categorization.